# Exercise set: predict the outcome of each tool change

Assume a Claude API conversation that sends the beta header `inline-tools-2026-09-15` and replays `thinking` blocks under preserved thinking, where the history before each block must be unchanged for it to verify. Earlier, an appended `role: "system"` message defined a tool called `get_forecast` by value, meaning a `tool_addition` block that contained the full definition. Predict each result before reading the answer.

**1. A network timeout makes your client send the same `get_forecast` definition a second time.**
Nothing changes. An identical definition has no effect, which makes it safe to resend on a retry.

**2. You append a `get_forecast` definition whose `input_schema` gains a `days` property.**
The new definition replaces the old one from that message on.

**3. You append a definition that reuses the name `get_forecast` for a different type of tool.**
The request returns a 400. Pick another name.

**4. You want the tool gone, so you delete the message that defined it.**
This is a history edit like any other for the preserved thinking check, and so is rewording that message. It must stay as sent if the thinking is to keep verifying.

**5. What is the correct way to withdraw it?**
Append a new `role: "system"` message with a `tool_removal` block that names `get_forecast` by reference. Leave both the earlier message and the `tools` array alone.

**6. You try to define the computer use tool in a message the same way.**
That is not possible during the beta, for computer use or for browser use. Declare those tools in `tools` and add them by reference.